**Q: I configured `ant` for Claude Models on Google Cloud (Anthropic managed), but my old Anthropic credentials keep getting used. What's overriding it?**

In the `ant` CLI (use 1.43.0 or later), several Anthropic credential settings rank above the Google Cloud ones. Unset the API key, auth token and profile variables, along with Anthropic's Workload Identity Federation variables:

```bash
unset ANTHROPIC_API_KEY ANTHROPIC_AUTH_TOKEN ANTHROPIC_PROFILE
unset ANTHROPIC_FEDERATION_RULE_ID ANTHROPIC_ORGANIZATION_ID \
  ANTHROPIC_SERVICE_ACCOUNT_ID ANTHROPIC_IDENTITY_TOKEN \
  ANTHROPIC_IDENTITY_TOKEN_FILE
```

Three flags outrank the Google Cloud settings too, so drop `--profile`, `--api-key-stdin` and `--auth-token-stdin` from your commands. The CLI differs here from this platform's SDK clients, which ignore `ANTHROPIC_API_KEY` and `ANTHROPIC_AUTH_TOKEN`.